Marcus is the operations lead at a logistics startup that subscribes to Claude's Team plan. He wanted his analyst to mark a set of approved queries for reuse and to share a shipments dashboard with colleagues who lack warehouse access. His question was whether someone had to switch these features on first.

On Team plans, both features in Claude Data are on by default. Certified queries let the data team certify the official queries it has approved so new dashboards can reuse them. Live sharing lets people in the organization who open a shared dashboard see results from the sharer's connections, even without access to the data source. Marcus still needs a data connector, such as a warehouse or CRM, because both features require one. If the company prefers otherwise, an admin can turn live sharing off separately in Organization settings > Artifacts.